**Q: Deck won't convert to PDF. Troubleshooting order?**

The pitch-deck skill in the Pitch Agent plugin of Anthropic's financial-services repository gives Claude three steps for a failed PDF or image conversion. First, check that LibreOffice, the tool the skill uses for validating slides, is installed:

```
which soffice
```

Second, try the alternative command:

```
libreoffice --headless --convert-to pdf presentation.pptx
```

If conversion still fails after that, the third step is to open the file manually in PowerPoint or LibreOffice and export it from there. Note the skill's standing warning that LibreOffice does not render PowerPoint files accurately, so the deck should be reviewed in Microsoft PowerPoint before distribution.